Up to one day can pass between adding your own encryption key to a Claude Enterprise organization and that key taking effect. An admin who adds the key in the morning therefore shouldn't assume that a chat written an hour later is already under it, because anything written before the key is in effect uses Anthropic's key. This delay of at most a day is part of setting up customer-managed encryption keys, abbreviated CMEK.